# Pausing a project and its scheduled tasks

Pausing a project is available in Claude Desktop on third-party (3P) 20.3155.0 or later, for a project that has a project chat. While the project is paused, its scheduled tasks (prompts saved with a schedule) don't run, and each task's **History** says that the project was paused. This lasts until the user resumes the project. At that point, a one-time task that was due more than a day earlier is turned off and doesn't run.